**We run Efficient mode to keep things lean. Can't we just layer Auto on top of it?**

The two don't combine. Auto, the beta model router for Enterprise plan organizations in unified Claude, isn't given to members whose role has Efficient mode on, so those people won't see it in the model picker. At the organization level, Auto and Efficient mode can't both be on for the whole organization.

Order matters when you make the change. Turn Efficient mode off and save that first, and then enable Auto through the "Auto model for unified Chat and Cowork" setting.